When a teacher wants a social studies lesson adapted for students at different proficiency levels, Claude needs pedagogy written for that subject: how to identify the lesson, ground it in standards and apply the differentiation rules. The `k12-lesson-differentiation` skill, one of the agent skills included with Claude for Teachers, loads that guidance from `references/social_studies.md`, published in the GitHub repository anthropics/k12-teacher-skills.